**The computer use tool and its built-in schema**

The computer use tool, Claude Platform's tool for screenshot, mouse and keyboard control of a desktop, is schema-less. Other tools come with an input schema that the developer provides. This one doesn't: its schema is built into Claude's model, and nobody calling the Claude API can modify it. Declaring the `computer_toolset_20260801` version therefore takes only a `type` entry in the `tools` array:

```json
{ "type": "computer_toolset_20260801" }
```

That single entry gives Claude 17 member tools, the individual actions such as `screenshot`, `left_click` and `type`, whose inputs Claude already knows.